**A PNG came back `not_applicable` and a password-protected workbook came back `unreadable`. Same thing?**

They mean different things. Both are values of `type` in the `purview_sensitivity_labels` object, which Claude's Compliance API uses (in beta, for Claude Enterprise organizations) to report Microsoft Purview sensitivity labels on uploaded files.

* `not_applicable` is about the kind of file. Anthropic doesn't read labels from that kind at all, and an image like your PNG is an example.
* `unreadable` means Anthropic couldn't read a label from the file. That happens, for example, with Office files that are damaged, password-protected, or saved in an older format, which fits your workbook.

Keep the two in separate buckets, and don't record `unreadable` as "no label", since it only says the read wasn't possible.